All the owner of a laundromat app wanted was an alert when a dryer finishes. The coding agent, powered by Claude Fable 5.1, delivered it along with a repaired pricing function, washer alerts nobody requested and several new test files.

On open-ended features, Claude Fable 5.1 sometimes delivers more than asked: nearby fixes, extended behavior and surplus committed tests. It responds well to explicit direction about what to leave out. With the following instruction in the agent's prompt, unrequested additions and committed test code drop substantially, with no measurable change in task success:

```text
If, while working or testing, you find a pre-existing bug, a performance concern, or behavior the task doesn't mention, don't fix, optimize or extend it in this change unless the requested behavior cannot work without it; report it as a follow-up in your summary. Where the task is ambiguous, implement the reading its wording and the surrounding code most directly support, state that assumption in your summary, and don't build for the other readings as well. Verify your work however you like; scratch scripts and quick checks need not be kept. Commit tests only where the task asks for them or this repository already keeps tests for this kind of change, sized like the neighboring test files — roughly one focused test per stated behavior — and don't turn scratch checks into additional permanent test files. This is about extras only: implement every behavior the task asks for, completely.
```